Claude Consumption Units are what Claude Platform on AWS usage is billed in, taking the place of prepaid credits. The billing runs through AWS Marketplace, so it moves there when you migrate from an existing Anthropic organization. Spend limits are handled in a different place: you set them in the Claude Console.